**Claude sent `{"restart": true}` to my bash tool. What am I supposed to do with that, and will my env vars survive?**

They won't survive. In the Claude API bash tool, `restart: true` asks your application to restart the bash session it owns. Handle it in three steps: kill the current shell process, start a new one, and return a `tool_result` block confirming that the restart happened. The new session begins clean. Its working directory, environment variables, and any running processes from before are gone, so later commands can't count on an earlier `cd`, an exported variable, or a process that was left running in the old shell.